**Q: I only changed one `.env` value to restore the idle cleanup limit on our Docker Compose stack for self-hosted Claude Managed Agents. Surely I can apply that while agents are working?**

Wait until no session is running. The limit, `CMA_SANDBOX_WORKSPACE_KEEP`, controls how long an idle session keeps its `/workspace` files. You apply a change to it by running this in the running release's Compose directory:

```bash
docker compose up --build -d
```

That command stops running sandboxes, so small as the edit is, applying it affects active work. Follow this order: copy any files that you want to keep, edit `.env`, wait for sessions to finish running, and then run the command.